**Where does the corporate-legal integration tracker actually save its data, and will I be told when something in it changes?**

The integration-management skill in Anthropic's anthropics/claude-for-legal repository stores its state in a YAML file inside the deal's folder:

```
~/.claude/plugins/config/claude-for-legal/corporate-legal/deals/[code]/integration-tracker.yaml
```

Here `[code]` is the deal code. The skill's steps have Claude load this file if it already exists, or create it when you run the skill with `--init`, and then read from and write to it as the post-closing work proceeds. On your second question, the skill directs Claude to do two things after any write to the tracker: show a summary of the changes, and surface any new flags.